A travel company's back-office assistant fills in booking forms on a desktop application. Told to "submit the form," it sometimes presses a similar-looking button elsewhere in the window. The click is accurate, but it is on the wrong control, and the developer's first instinct is to recheck the coordinate math.

For Claude's computer use tool, which gives Claude screenshot, mouse and keyboard control of a desktop, this symptom points elsewhere. Clicking the wrong element entirely is usually caused by an ambiguous instruction or by visually similar elements sitting near each other.

Two changes to the prompt address it. The developer should write positional prompts that say what the element looks like and where it is, such as "the blue Submit button in the bottom-right." It also helps to break the interaction into smaller steps, for example filling in the passenger fields first and submitting afterward.